**`WorktreeCreate` and `WorktreeRemove` hook results**

`WorktreeCreate` hooks in Claude Code return a path. A command hook prints the worktree path on stdout, and an HTTP hook returns it as `hookSpecificOutput.worktreePath`. If the hook fails or the path is missing, creation fails. `WorktreeRemove` hooks signal by exit code: any non-zero code makes the removal fail if the directory still exists afterward. JSON output from `WorktreeRemove` is discarded.